**Q: Our licenses are compatible. What else does `/oss-review` look at before we open-source a repo?**

A: Five more items are on the outbound check in the `/oss-review` skill of Anthropic's claude-for-legal ip-legal plugin. It confirms that the LICENSE file is present and correct. It confirms that a NOTICE file is present and lists the required attributions, for Apache-2.0 and others. Third-party license texts must be bundled where required. The repo history is checked for proprietary or confidential code, customer data and embedded credentials, none of which should be there. Finally, the skill confirms trademark and brand policy for any project name, a question it treats as separate from the copyright license.